# Rules that depend on the history, not on what is still running

In the Claude Messages API, an async tool call is first answered with a running result, a `tool_result` with `status: "running"`, and can receive late results afterward. Several validation rules look at whether such results are present in `messages`. A call that finished long ago still triggers them.

**Which tools qualify.** A running result is valid only for a call to a custom tool that the request defines. The bash tool and the wait tool are not custom tools, so their calls can't be async. Marking one as running returns the 400 error `only when the call's tool is a custom tool that the request defines`. Replace that call's results with a single final result, sent once the tool is done.

**How long a definition lasts.** The same error appears when a custom tool's definition is removed while one of its running results remains in `messages`. The path in the message names the running result, which can be many turns old, even if the request sends no new result. Deleting only a late result changes nothing, because the running result needs the definition too. Restore it and keep it in later requests.

**How the conversation can shrink.** The `compaction` parameter belongs to compaction on demand. With any running or late result in `messages`, including results of ended calls, it returns `` `compaction` cannot be used with a running or late `tool_result` ``. Omit the parameter. Compaction at a token threshold, a `context_management` edit, works with async tools, provided `messages` hold no `compaction` block that compaction on demand returned. When such a block is present, the API refuses the threshold method as well, and the `compaction` parameter becomes usable again only after the async calls are turned into ordinary calls with one final result each.